**Reading a three-level trace from a Ruby job that calls Claude**

Picture a Ruby job that wraps its work in an OpenTelemetry span of its own and calls the Claude API through the Anthropic Ruby SDK while that span is open. Reading the resulting trace from the outside in, the first level is the job's span. One level down is the span for the SDK call, and inside that is the span from the API. These are the application span, the SDK span and the API span. This nesting is how API spans become connected to an application's traces, and it depends on making the SDK call inside the application's span.